`video-capturing-change` and `video-dimension-change` are two Video-category events of the Zoom Video SDK for Web. The first fires when the local video capture state changes, and the Zoom plugin's event-handling guide gives its `state` values as `'Started'`, `'Stopped'` and `'Failed'`. The second fires when the video resolution changes, with `width`, `height` and `type` in the payload.

```javascript
client.on('video-capturing-change', (payload) => {
  console.log('Video capture:', payload.state);
});

client.on('video-dimension-change', (payload) => {
  const { width, height, type } = payload;
  console.log('Video dimension:', width, 'x', height, type);
});
```